Two kinds of guidance tell a commerce agent in anthropics/commerce-agents how to use its UI components, and they sit in different places. The line explaining when to use one specific component is that component's tool description. The general guidance, covering which component closes a turn and the division in which text holds the reasoning while cards hold the data, belongs in static prompt material. The commerce-ui-tools skill calls this second group the composition rules.